Midway through an afternoon of testing, Ingrid upgrades the MCP Inspector. Her next `mcpdo` command fails with `daemon_version_mismatch`, and she is puzzled because she never launched any background process.

`mcpdo` keeps connections to Model Context Protocol servers open across many calls, and a daemon, which is a background process, holds those connections. The daemon starts automatically and exits about a minute after the last connection closes. Ingrid's daemon was still running from the previous release when she upgraded, and a daemon left over from the previous release is refused with that error.

The fix is to stop it:

```bash
mcpdo daemon stop
```

Her next command, such as `mcpdo connect my-server`, starts a fresh daemon without any separate start step. On a shared machine, she should read the guidance on the mcpdo connection daemon before using it.